A ski resort's operations bot should announce "added host X, dropped host Y" whenever staff edit the websites set up for Claude in Slack. Its developer can't find an old value anywhere in the update record.

There is none to find. In the Activity Feed, Claude Tag's `ccr_agent_proxy_rule_created` and `ccr_agent_proxy_rule_updated` events are snapshots: each one shows the domain entry as it stands once the change is done. The bot has to work out the difference itself, by keeping the earlier event with the same `rule_id` and comparing fields such as `hosts`, `ports`, `methods` and `action`.

One kind of edit stays invisible to this comparison: a rewrite of the text of a path pattern or path prefix. Events are recorded only while the Compliance API is on, and the Claude Tag API is in beta for Claude Enterprise organizations only.